Morning commuters need a city-events digest by six, so its developer wants the overnight collection job abandoned if it takes more than three hours. He looks for a timeout argument to pass from his backend.

In Claude Managed Agents (beta), that job is a dynamic workflow run, started by the agent to handle work with many pieces. A run has a lifetime of 24 hours by default. His code can't set that value, but the agent can give a run a shorter lifetime, so the three-hour request has to go to the agent.

When a run outlives its lifetime, it ends with `result.error.type: "timeout_error"`. A pause might not stop the lifetime from passing. A run left paused, for example at the session's budget, can therefore end with `timeout_error` too, and his handler for `workflow_run.status_ended` should expect that outcome.